**Plugins from user-added marketplaces that stop loading after a Claude Desktop update**

Plugins from a marketplace that a user added can stop loading once Claude Desktop updates to v2.16120.0 (2026-09-29) or later. Before that release, a `false` managed setting merely prevented adding marketplaces. That release made it hide unprovisioned marketplaces across all tabs, refuse their installs and updates, and confine sessions started by the app to four plugin origins: the organization's marketplaces, its plugins directory, the app's own uploads and the user's skills folder. The app deletes nothing. An administrator brings everything back by removing the key, or switching it to `true`; its name is `userPluginMarketplacesEnabled`.